Subagents can spawn other subagents, and a TypeScript Agent SDK app on v0.3.238 or later can see each one's nesting level when it starts. A subagent launched by the main thread sits at level `1`, one launched by that subagent sits at level `2`, and so on. Only subagent tasks, those with `task_type: "local_agent"`, get this number. It arrives on the `task_started` message (`SDKTaskStartedMessage`) as `spawn_depth`.

```typescript
if (message.type === "system" && message.subtype === "task_started") {
  const indent = "  ".repeat(message.spawn_depth ?? 0);
  console.log(indent + message.description);
}
```